# Questions from a First Session with the Task Board

A developer has just started the email agent demo from anthropics/claude-agent-sdk-demos, a TypeScript project with a React client, and wants to explore the included Task Board.

**How does the first task get onto the board?**
A plain request to the agent is enough: "Create a task to review the quarterly report, high priority, due next Friday". Tasks can also show up without being asked for, because the system can pull action items out of emails. Tasks link back to their source emails, and the board sorts them into the Kanban columns To Do, In Progress and Done.

**Which code is responsible?**
The action `create-task.ts` creates tasks, and `update-task-status.ts` moves them between columns. The data structure is defined in `agent/custom_scripts/ui-states/task-board.ts`, and `client/components/custom/TaskBoard.tsx` draws it.

**How does the browser learn which templates exist?**
On WebSocket connect, the server sends the initial templates. A `ui_state_templates` message carries `templates: UIStateTemplate[]`, and a `component_templates` message carries `templates: ComponentTemplate[]`.

**Can templates be listed over HTTP as well?**
Yes. `GET /api/ui-state-templates` lists the UI state templates, and `GET /api/component-templates` lists the component templates.

**How can the stored data be inspected?**
`GET /api/ui-states` lists all UI states, the persistent data records that components display. With a state ID in hand, `GET /api/ui-state/:stateId` fetches that one state.

**What about changing or removing a state after experimenting?**
The same path accepts two more methods. `PUT /api/ui-state/:stateId` updates the state, and `DELETE /api/ui-state/:stateId` removes it.